**Q: I've got bench scientists, bioinformaticians and a few PIs all curious about Claude Science. Who should go first? I'm honestly torn.**

Start with the computational people. Anthropic's Claude Science adoption roadmap advises identifying 2–3 champion groups in computational biology or bioinformatics, which it calls the natural starting point. Each pilot team should have a motivated lead who is already pushing on AI and whose work is analysis-heavy and standard-shape.

The others are expected to join behind them. Anthropic reports that its early-access pattern is that wet-lab scientists and PIs follow quickly once they see a colleague run an analysis they could not have run themselves.